**How long does one manga volume take at Orange now that it uses Claude?**

Generation time came down to under 2 hours per manga volume, from over 10 hours before. That figure comes from Anthropic's case study of Orange, the startup that uses Claude to produce English-translated digital manga. Both numbers are bounds: the earlier time was more than 10 hours, and the time with Claude is less than 2. They describe generation time for a volume, and Orange's process also involves professionals who polish the dialogue, as manga artist Yajima noted when describing the company's localization.